Listing only the `us` geo's usage, model by model, lets a Claude Console organization check routing under its data residency controls:

```bash
curl "https://api.anthropic.com/v1/organizations/usage_report/messages?\
starting_at=2026-02-01T00:00:00Z&\
ending_at=2026-02-08T00:00:00Z&\
inference_geos[]=us&\
group_by[]=model&\
bucket_width=1d" \
  -H "anthropic-version: 2026-10-21" \
  -H "x-api-key: $ANTHROPIC_ADMIN_KEY"
```

To see the geos side by side, replace the filter with `group_by[]=inference_geo`. Besides `us`, the valid values are `global` and `not_available`, which covers models released before February 2026. The filter is `inference_geos[]`, on the legacy Usage and Cost API's usage endpoint.